**Connecting your own browser automation to Claude**

When no provider's driver fits, you can wire a library such as Playwright to Claude's browser use tool yourself, through the beta browser toolset in Anthropic's Python or TypeScript SDK. You write one member for each action your browser can perform and skip the others. A member gets the call context plus its input as a typed object such as `BetaBrowserNavigateInput`, found in `anthropic.types.beta` (TypeScript: `@anthropic-ai/sdk/resources/beta`). The class that holds these members is your subclass of `BetaAbstractBrowserToolset20260801`.